**Why no replies exist when a batch call returns**

Submitting a Message Batch to the Claude API does not block. In the Python SDK, `client.messages.batches.create()` hands control back immediately, with none of the requests answered yet; Claude answers them later. The app therefore needs a signal for when all requests are done. That signal is a value that reads `in_progress` at first and `ended` after the last request finishes, held in the batch's `processing_status`. Given a `batch` created earlier:

```python
batch = client.messages.batches.retrieve(batch.id)
finished = batch.processing_status == "ended"
```